December is coming, and the manager of a customer support team has to plan coverage. He wants to know who has booked leave, how many days people have left, which holidays fall in the period and what the attendance records show. He would rather ask in Claude than click through calendars.

For organizations on Shapes, the Shapes plugin in the Claude Marketplace covers this ground. Shapes MCP, its connection between Claude and live HR data, names its time-off tools with the phrase "time away." They are `get_time_away_bookings`, `get_time_away_reasons`, `time_away_insights`, `get_time_away_reason_policies`, `get_time_away_policy_assignments`, `get_time_away_balance`, `get_time_away_days_grants` and `get_time_away_holidays`. Attendance has its own tool, `get_attendances`. Time off is also one of the topics the Shapes listing says users can ask Claude about directly.